# Worked example: one assistant, three MCP servers

A developer wants an AI application to work with a code repository, a database and some external APIs. The Model Context Protocol (MCP), version `2026-07-28`, handles this with a client-host-server architecture built on JSON-RPC, whose focus is exchanging context between clients and servers.

**Step 1: split the work into servers.** MCP servers offer specialized context and capabilities by exposing resources, tools and prompts, the MCP primitives. Each operates independently with a narrow responsibility. The developer chooses three:

- A files and Git server, running as a local process.
- A database server, also a local process.
- An external APIs server, running as a remote service.

MCP intends servers to be composable, so these three can be combined over the shared protocol while each stays isolated.

**Step 2: let the application be the host.** One host can run multiple client instances, so the application starts three clients, one for each server. Complex orchestration lives in the host, which is why each server can remain small and easy to build around a well-defined capability.

**Step 3: follow a request.** The user asks for a database result to be written into a file. The database server receives only the context needed for its part. It cannot read the whole conversation, which stays with the host, and it cannot see into the files and Git server. The host controls the cross-server step and involves the files and Git server through that server's own client.

All three servers must respect security constraints, and the host process enforces the boundaries between them. This arrangement is how MCP lets users integrate AI capabilities across applications with concerns kept isolated.